The quarter has just closed, and Priya owes her largest consulting partner a formal review of how the three months went. She manages partner relationships for a marketing software company and wants a document about this one partner.

The `generate-qbr` skill in the EULER for Partner Managers plugin fits that request. A QBR is a Quarterly Business Review, and the plugin's Claude marketplace listing says the skill generates a QBR document for a specific partner using EULER MCP tools.

The listing also says when the skill applies: whenever the user mentions a QBR, a quarterly review or a partner business review. With the plugin added to Claude, Priya can name the partner and ask in those terms, for example "Prepare a quarterly review for this partner." The plugin's skills are intended for partner-relationship managers at customer-admin scope.